More relevant results, with limited potential for harmful outputs, was the aim Anthropic gave for optimizing Claude's performance with the expert knowledge and proprietary data of Amazon Web Services (AWS) customers. On September 28, 2023, Anthropic described this as something it would offer, having recently shared the plan. The technique was secure customization and fine-tuning of Claude models, to be delivered through the Amazon Bedrock service.